Eight parts make up a legal response template: its category, a descriptive name, the use case, the escalation triggers that say when the template should not be used, the required variables to customize each time, the body text, the follow-up actions and the date it was last reviewed. That structure, together with the instruction to sort templates by category and keep them in the team's local settings, comes from the legal-response skill (`/legal-response`) in Anthropic's Legal Productivity Plugin.